A tools developer has written a plugin whose own code calls connector tools directly. Testing it in his company's third-party (3P) deployment of Claude Desktop, he sees no approval prompt at all: most calls simply run, and one is rejected outright.

Both results follow from Claude Desktop v4.23118.1 (2026-11-09). In third-party deployments it changed tool calls made by a plugin's own code, called a mod, rather than by Claude, so that they never show an approval card. These calls run where only the user's approval or Auto mode would have stopped them, and that includes connector tools with no `toolPolicy` entry. A mod's call to a tool set to `ask` is refused. For his rejected call, he should check whether that tool is set to `ask`.